**Two of my Claude Code settings files disagree on `enableAllProjectMcpServers`. Which value wins?**

The answer depends on whether you have accepted the folder's trust dialog. This Boolean setting, when `true`, approves every MCP server in project `.mcp.json` files without a prompt.

In a trusted folder, a `false` in a higher-precedence settings file overrides a `true` in a lower-precedence one. In a folder you haven't trusted, a single `true` in any file that Claude Code honors is enough to approve all project servers. The honored sources there include user settings, managed settings and `--settings`, while the shared `.claude/settings.json` is ignored for this key.

In both cases, a server listed in `disabledMcpjsonServers` remains rejected.